`requestMediaDevicePermission` and `requestMediaDevices` are the first two Zoom Probe SDK calls made on `prober`, the `Prober` instance, in the Zoom plugin's Diagnostic Page Pattern example. The first asks for audio and video permission, and the second lists the devices. Each result is inspected for an `error` property, and a failure causes an early return whose `stage` field names the step that went wrong.

```javascript
const permission = await prober.requestMediaDevicePermission({ audio: true, video: true });
if (permission.error) return { ok: false, stage: "permission", error: permission.error };

const devices = await prober.requestMediaDevices();
if (devices.error) return { ok: false, stage: "devices", error: devices.error };
```